**Handing Bash decisions back to the classifier**

If a bare `Bash` ask rule is catching every command in a session where Claude Code's classifier was expected to review them, the fix is in the rule. Delete it, or replace it with something specific such as `Bash(git push *)`, and the classifier decides on the commands that the rule no longer covers. Turning on `sandbox.autoAllowBashIfSandboxed` does not help, because on Claude Code v2.1.345 or later that setting approves no commands in auto mode.